"Public cannot be private" is an error that can appear while setting up Code Review for Claude Code, the pull request review feature on Team and Enterprise plans, on a self-hosted GitHub Enterprise Server (GHES) instance. It indicates that the GHES hostname doesn't resolve to a publicly routable IP address. To clear it, update DNS or the network configuration so that the hostname resolves to a public IP, then retry the setup.